A systolic blood pressure above 180 mmHg (SBP >180 mmHg) and a heart rate above 120 bpm (HR >120 bpm) are the two example cutoffs given for counting how often vital signs fall outside normal ranges. That outlier count sits beside the mean and standard deviation at every time point and the mean change from baseline with its 95% confidence interval. Together these make up the vital signs summary in the safety analyses (9.4.4) of Anthropic's clinical-trial-protocol skill from the life-sciences repository.